**Q: We already run our own security tooling. Do I have to open the Claude Enterprise security center page to see results, or can we pull the data in programmatically?**

Programmatic access is available when Compliance API is enabled for your organization. With it enabled, you can read security center data programmatically and bring it into your security tools. That data comes from the page in Organization settings that compares your Claude settings with Anthropic's recommended configuration across chats, Claude Cowork, and Claude Code.

Changes are reported too. When a security control's status changes, an event is sent to your organization's activity feed. The possible statuses are Passed, Failed, Not attested, and Shown for information.